**Method names for the AWS enrollment URL call in each language?**

*Polyglot shop on Claude Platform on AWS. We need to create Verification Portal enrollment links for user profiles from several services and a shell script.*

On Claude Platform on AWS the call is `POST /v1/user_profiles/{id}/enrollment_url`, and the SDKs and CLI all place it under the beta namespace:

| Client | Call |
|---|---|
| Python | `client.beta.user_profiles.create_enrollment_url()` |
| TypeScript | `client.beta.userProfiles.createEnrollmentURL()` |
| C# | `client.Beta.UserProfiles.CreateEnrollmentUrl()` |
| Go | `client.Beta.UserProfiles.NewEnrollmentURL()` |
| Java | `client.beta().userProfiles().createEnrollmentUrl()` |
| PHP | `$client->beta->userProfiles->createEnrollmentURL()` |
| Rust | `client.beta().user_profiles().create_enrollment_url()` |
| CLI | `ant beta:user-profiles create-enrollment-url` |

Watch the casing: TypeScript, Go and PHP write `URL`, while C# and Java write `Url`. Go's method begins with `New` where the other SDKs use a form of `create`.